Offline evals for analytics agents, as Anthropic's data team defines them in its June 3, 2026 article "How Anthropic enables self-service data analytics with Claude," are simple question/answer pairs. The team compares them to offline testing for an ML model. They have a clear limit: they don't tell you how your online agents perform. What they do offer is a good sense of whether the system will have any critical gaps.